**Setting up a tool that lets Claude Sonnet 5.5 message the user**

A tool for sending the user a message gives Claude Sonnet 5.5 a way to show exact text partway through a long turn, for instance a code snippet or a question it needs answered. Two setup rules apply. The prompt should restrict the tool to that kind of content. The tool should also be declared in the first request of the session, which keeps the `tools` list (`Tools` in C# and Go) from changing later.